GBD Compare and the Results Tool, both from the Institute for Health Metrics and Evaluation (IHME), are not meant to be replaced by asking Claude about Global Burden of Disease (GBD) data. The conversational route is positioned as a complement to them, a fast front-end for exploring the data. That positioning is the claim of the Claude marketplace listing for the connector named IHME GBD.